**Design note: automatic first drafts of postmortems in Claude Cowork**

**Goal.** A postmortem draft should exist before the review meeting is scheduled, and it should follow team conventions whoever was on call.

**Base component.** The Engineering plugin's `/incident-response` skill runs a workflow of triage, communication, and postmortem writing. It already knows how to walk an incident channel and rebuild a timeline, so we start from it.

**Customization.** Plugin skills are starting points, open to a team's own practices and expertise. Work completed in a task can also be saved as a new skill. After drafting one postmortem and giving feedback, we send:

```
Make what we've done in this task so far into a skill, or edit the /incident-response skill with my feedback.
```

The customized skill holds our template, our severity definitions, and our blameless-language rules.

**Trigger.** A scheduled task runs the skill on a recurring timetable. It is created by asking Claude to set one up or by opening Scheduled in the sidebar. Our request:

```
Set up a scheduled task for every weekday at 6pm: check PagerDuty for incidents resolved in the last 24 hours, run /incident-response on each one, and write the draft to Incidents/<incident-id>/incident-response-draft.md.
```

Each resolved incident that the task finds gets a first draft in its matching folder.

**Distribution.** The customized skill is shared with teammates so that all on-call engineers produce the document in the same way. The review meeting then opens with whether the draft is right, not with who will write it.